**How do I manage Zoom Rooms signage playlists by API, including what's in a playlist and which rooms it's published to?**

Use the paths under `/rooms/content/digital_signage/playlists` in the Zoom Rooms Content API. The Zoom plugin for Claude lists nine operations for Digital Signage library playlists:

```
GET|POST         /rooms/content/digital_signage/playlists
GET|PATCH|DELETE /rooms/content/digital_signage/playlists/{playlistId}
GET|PUT          /rooms/content/digital_signage/playlists/{playlistId}/contents
GET|PUT          /rooms/content/digital_signage/playlists/{playlistId}/rooms
```

On the first path, `GET` lists playlists and `POST` adds one. A single playlist is read, updated or deleted by `playlistId`. Its content items are read with `GET` and updated with `PUT` on `/contents`, while its published rooms are listed with `GET` and updated with `PUT` on `/rooms`. Note the method difference: the playlist itself takes `PATCH`, but its contents and rooms take `PUT`.